Claude Haiku 5.5, whose model ID on the Claude API is `claude-haiku-5-5`, carries the lifecycle status Active (latest). Anthropic released it on October 7, 2026. The model is built for high-volume, latency-sensitive work such as classification, routing, extraction, and subagent tasks. The Model deprecations page on Claude Platform tracks lifecycle status and retirement commitments for every Claude model, including this one.